**What a flagged message read needs on Claude Platform**

To read a flagged message through the Safety Cases API on Claude Platform, use an access token for flagged messages that belongs to a user or service account with the admin role and carries the scope `flagged_messages:read`. Where your organization has an IP allowlist, the request has to originate from a listed address. Other credentials sitting in `ANTHROPIC_AUTH_TOKEN` or `ANTHROPIC_API_KEY` should be unset. These are the items to work through when the read comes back with status 403.